**Stopping a batch job when the queue is empty**

A developer at an accounting firm runs invoice-reconciliation agents with Claude Managed Agents (beta), executing their tools on the firm's own machines in a self-hosted sandbox environment. A scheduled nightly job should pick up whatever sessions are waiting and then exit. Her loop keeps waiting for more, so she wrapped it in a kill timer.

The work poller has an option for this. The poller is the SDK helper that polls the environment's work queue and gives your code each claimed session: `work.poller()` in Python, `new WorkPoller()` in TypeScript, and `environments.NewWorkPoller()` in Go. Its `drain` option (`Drain` in Go) sets whether polling stops once the queue is empty, rather than waiting for new work. With draining on, the nightly job stops polling after the backlog is claimed, and the kill timer is unnecessary.